**TypeScript, Claude Managed Agents: I need the exact object for mounting `main`. And is the token in it my GitHub MCP login?**

This entry goes in the `resources` array passed to `client.beta.sessions.create`:

```ts
{
  type: 'github_repository',
  url: 'https://github.com/owner/repo',
  authorization_token: process.env.GITHUB_TOKEN,
  checkout: { type: 'branch', name: 'main' },
}
```

Replace the URL with your repository's. The `checkout` object selects the `main` branch explicitly, and omitting it gives you the repo's default branch.

As for the token, no. `authorization_token` is the repo clone token, a GitHub Personal Access Token with repository access. The GitHub MCP server authenticates with a different credential, an OAuth credential kept in a vault and attached to the session through `vault_ids`.